Claude Fable 5.2, Claude Mythos 5.2, Claude Opus 5.6, Claude Sonnet 5.6 and Claude Haiku 5.5 each hold the top version number in their family of current Claude models. Their aliases, the IDs recommended for Claude API calls, are `claude-fable-5-2`, `claude-mythos-5-2`, `claude-opus-5-6`, `claude-sonnet-5-6` and `claude-haiku-5-5`. One of the five has a condition: Claude Mythos 5.2 is available to verified organizations only.